Maintainability, time to market, team familiarity, cost and complexity are the considerations that Claude is told to weigh when spelling out the trade-offs of a design with Anthropic's Engineering plugin. The premise is that no decision is free of trade-offs, so they should be stated openly. This guidance forms Trade-off Analysis, step 5 of the plugin's `system-design` skill in the GitHub repository anthropics/knowledge-work-plugins.